**Q: I'm reviewing a handler for an Email Agent Demo action. Am I right that errors should be caught and returned as a failed result?**

Correct. The action-creator skill's pattern in Anthropic's Email Agent Demo wraps the work in try-catch. On success, the handler calls `context.notify` and returns `success: true` with a `message`, optional `data` and optional `refreshInbox: true`. On failure, it logs the error and returns `success: false` with a failure message.

```typescript
export async function handler(
  params: Record<string, any>,
  context: ActionContext
): Promise<ActionResult> {
  try {
    context.notify("Action completed successfully", {
      type: "success",
      priority: "normal"
    });
    return {
      success: true,
      message: "Action completed successfully",
      data: { /* optional structured data */ },
      refreshInbox: true
    };
  } catch (error: any) {
    context.log(`Action failed: ${error}`, "error");
    return {
      success: false,
      message: `Failed: ${error.message}`
    };
  }
}
```